**The project knowledge base in Claude**

The project knowledge base is the space on the right side of a Claude project's main page. Clicking its "+" button lets you add content: relevant documents, text files or code snippets. Claude processes what you upload and uses it as context in your chats within that project. Anything placed there applies across all of the project's chats, not just one of them.